**Q: Our repo has `CLAUDE.md` symlinked to `AGENTS.md`. I assumed Claude Code would write through the link like an editor does, but it refused. Why?**

Claude Code declines to write when the requested location is itself a symbolic link. For your file the reason reads `it is a symbolic link. Write to the link's target path instead`, which points Claude at the target, here `AGENTS.md`. The same condition caught by another writer, such as a write to a symlinked `.mcp.json`, produces `Refusing to write through symlink: <path>. Resolve the symlink and pass the real target path explicitly.` A related case involves the folder: `Refusing to write into symlinked directory: <path>` appears when the directory containing the file is a link, for example a project's `.claude/` directory linked somewhere else.